**How to receive Zoom webhooks with the Zoom plugin's `ingestWebhook` pattern**

The distributed meeting reference in the partner-built Zoom plugin (repository anthropics/knowledge-work-plugins) gives TypeScript examples for webhook ingress. These steps follow them.

1. **Answer URL validation first.** When the event is `endpoint.url_validation`, reply with the payload's `plainToken` and an `encryptedToken`, the hex HMAC-SHA256 of that token keyed with the webhook secret.

```ts
const plainToken = req.body.payload?.plainToken;
const encryptedToken = crypto.createHmac('sha256', secret).update(plainToken).digest('hex');
return res.json({ plainToken, encryptedToken });
```

2. **Check freshness.** Read the timestamp from `x-zm-request-timestamp`. The `verifyWebhook` function rejects a request whose timestamp differs from the current time by more than 300 seconds, which reduces replay risk.

3. **Check the signature.** Build the expected value from the raw body and compare it with the `x-zm-signature` header.

```ts
const msg = `v0:${ts}:${rawBody}`;
const expected = `v0=${crypto.createHmac('sha256', secret).update(msg).digest('hex')}`;
return sig === expected;
```

If verification fails, respond with 401 and `invalid_signature`.

4. **Write durably, then acknowledge.** Publish the body to the `zoom.webhook.raw` topic and send 200 only after that succeeds. When the publish fails, send 503 with `queue_unavailable`. A non-200 response makes Zoom retry, which gives at-least-once delivery.

```ts
try {
  await queue.publish('zoom.webhook.raw', req.body);
  return res.status(200).send('ok');
} catch {
  return res.status(503).send('queue_unavailable');
}
```

Step 4 applies the architecture's backpressure rule, under which every webhook event and every meeting command is queued. Poison messages go to a dead letter queue (DLQ).